A training coordinator asks the engineer on her team for a normal video file of a workshop that their Windows bot captured from a Zoom meeting. What the engineer has is `output.yuv`, a raw video dump from the Zoom Meeting SDK for Windows.

The zoom-meeting-sdk-windows skill, which ships in the partner-built Zoom plugin in the anthropics/knowledge-work-plugins repository, supplies an ffmpeg command that turns such a file into an MP4:

```cmd
ffmpeg -video_size 1280x720 -pixel_format yuv420p -f rawvideo -i output.yuv -c:v libx264 output.mp4
```

The first three flags are there because raw YUV files have no headers and their format must be given explicitly. They state the frame dimensions (1280x720 is the example value), the I420/YUV420 planar pixel format, and raw input with no container. The command then reads `output.yuv`, applies `-c:v libx264`, and writes `output.mp4`.